Estimating the cost of a Claude API workload that uses the Batch API or prompt caching takes more than the base input and output prices. The developer also needs the batch discount and the caching rates, and a cache read is not priced the same way on every model: it is 10% of base input on Claude Sonnet 5 and 5% on Claude Sonnet 5.6. The complete price list, with batch discounts and prompt caching rates included, is the Claude Platform Pricing page at https://platform.claude.com/docs/en/about-claude/pricing.